Priya runs a small ceramics studio and has a new glaze line to announce. She needs a blog post for her site, a few subject lines for her mailing list and a shorter version for Instagram, and she would rather not start each one from a blank page.

The marketing plugin in Anthropic's GitHub repository anthropics/knowledge-work-plugins includes a skill for this, named draft-content. It drafts six kinds of content: blog posts, social media posts, email newsletters, landing pages, press releases and case studies, with formatting specific to each channel and SEO (search engine optimization) recommendations. Its description says to use it when writing any marketing content, when headline or subject line options are needed, or when adapting a message for a specific platform, audience and brand voice.

Priya installs the plugin with:

```bash
claude plugin marketplace add anthropics/knowledge-work-plugins
claude plugin install marketing@knowledge-work-plugins
```